Jonas began refactoring a payments module in a Claude Code cloud session while using a browser at a coworking space. Back at his workstation, he wants to carry on in his terminal, and he is about to copy the conversation by hand into a fresh session.

Teleporting makes the copying unnecessary. In Claude Code, it continues a cloud session on your own machine. From the shell, Jonas runs:

```
claude --teleport
```

If he is already inside a Claude Code session, he types `/teleport` instead. The `--teleport` flag lets him switch contexts between local and cloud sessions, and it is one of the ways Claude Code moves sessions back and forth between mobile, web, desktop and terminal. For the other direction, the `&` command sends a session to the cloud.